# Code review: reusing the agent toolset in the wrong runner

The change below uses the Anthropic Python SDK. `env` is an `AgentToolContext`, the workdir and skills context from `anthropic.lib.tools.agent_toolset`.

```python
@beta_async_tool
async def deploy(target: str) -> str:
    ...  # calls a blocking build step directly

runner = client.beta.messages.tool_runner(
    model="claude-sonnet-5-6",
    max_tokens=1024,
    messages=[{"role": "user", "content": "Use the available tools"}],
    tools=[*beta_agent_toolset_20260401(env), deploy],
)
```

**Comment 1: this leaks shells.** `beta_agent_toolset_20260401(env)` returns the six standard tools, `bash`, `read`, `write`, `edit`, `glob` and `grep`. The Messages tool runner never calls a tool's `close`, so every run that includes `bash` leaves a shell behind. Either move to the session tool runner (`client.beta.sessions.events.tool_runner(...)`) or the environment worker (`client.beta.environments.work.worker(...)`), or drop `bash`. The return value is a plain `list[BetaAsyncFunctionTool]`, so a comprehension is enough:

```python
tools = [t for t in beta_agent_toolset_20260401(env) if t.name != "bash"]
```

**Comment 2: `deploy` blocks.** You plan to reuse this tool in the self-hosted environment runner, which executes a managed agent's tools locally. Async tools there have to stay non-blocking. Hand the build step to `anyio.to_thread.run_sync`, or rewrite the tool as a sync function with `@beta_tool` and reach async code through `anyio.from_thread.run`.

**Comment 3: plan for cancellation.** In that runner, an interrupt or the 325 s limit can cancel a call. If `deploy` remains async and awaits anything during cleanup, shield those awaits.

**Comment 4: check concurrency before raising the limit.** The self-hosted runner executes calls one at a time by default. A higher `max_concurrent_calls`, or `None` for no limit, lets calls from different session threads overlap, and `deploy` would then need to be safe to call concurrently.